**I got two `AssistantMessage` objects for one reply from the Agent SDK. Is that a duplicate?**

*I expected one message per response, but Claude wrote a sentence, called a tool, and I received two.*

They aren't duplicates. In the Claude Agent SDK, Claude Code emits an `AssistantMessage` each time a non-empty content block completes. A response containing a text block and a tool call therefore produces two of them, and each holds only its own block: one has the text, the other has the tool call. You can tell they belong to the same response because they share a message ID. Read it as `message.message.id` in TypeScript and as `message.message_id` in Python, and group on that value if you want one entry per response.